**I've been an MCP Maintainer for seven months. Do I become a Core Maintainer automatically now?**

No. Core Maintainer status in the Model Context Protocol (MCP) project comes by invitation after sustained Maintainer contribution, and time served is only one requirement. You need six or more months as a Maintainer or in equivalent standing, demonstrated judgment on project-wide decisions, and trust across organizations. Timelines on the MCP contributor ladder are minimums, and advancement is discretionary.

Two routes lead into the role. A majority of Core Maintainers can nominate you, after which the Lead Maintainers approve, or the Lead Maintainers can appoint you directly. Removing a Core Maintainer is likewise a decision for the Lead Maintainers, who hold the project's founding role.